A record whose safety status is unknown is kept out of the two downtime rankings, the totals and the loss pricing in Anthropic's Claude for Manufacturing plugin. It is still shown, with asset, start time and the reason, under the label "Blocked — safety status unknown". Higher still, ahead of the freshness banner and all other content, are the compute engine's `safety:` lines (`lockout` in `compute-engine.md`) and then any safety-flagged diagnosis records. These placements govern the top of the Today panel on the morning-plant-pulse skill's dashboard.